**`usage.speed`**

`speed` is a field in the `usage` object of a Message returned by the Claude Messages API. It reports the inference speed mode that was used for the request. The value is either `"standard"` or `"fast"`, and the field may also be null. It is separate from `usage.service_tier`, which has a `"standard"` value of its own but names the tier that the request used.